**Onboarding checklist: credentials, workspaces and user profiles in the Claude API TypeScript SDK**

Before a new engineer ships code that uses `@anthropic-ai/sdk`, four checks cover where credentials, workspace ids and profile ids go.

**1. Does local code avoid hardcoded keys?** The default for development is the empty constructor. It resolves credentials from the environment, using `ANTHROPIC_API_KEY`, or `ANTHROPIC_AUTH_TOKEN`, or an `ant auth login` profile.

```typescript
const client = new Anthropic();
```

**2. Is every `apiKey` option justified?** The constructor does accept a key directly. Reserve that form for the case where one specific key must be injected.

```typescript
const client = new Anthropic({ apiKey: "your-api-key" });
```

**3. Is the key scoped to a single workspace?** If it is not, the client names the workspace through the `anthropic-workspace-id` header, set in `defaultHeaders` at construction. The value is a workspace id of the form `wrkspc_...`.

```typescript
const client = new Anthropic({
  defaultHeaders: { "anthropic-workspace-id": "wrkspc_..." },
});
```

**4. Are user profiles attached in the right place?** A profile id belongs on the request, whereas the three settings above belong on the client. Profiles are a non-beta feature with three calls: `client.userProfiles.create(...)` makes one, `client.userProfiles.retrieve(id)` fetches one by id, and `client.userProfiles.list()` lists them. The id that comes back is sent as `user_profile_id` on `client.messages.create`.

```typescript
const response = await client.messages.create({
  model: "claude-opus-5-6",
  max_tokens: 16000,
  user_profile_id: profileId, // id returned by client.userProfiles.create(...)
  messages: [{ role: "user", content: "Suggest a name for a hiking club." }],
});
```